**log-wrapper.sh**

log-wrapper.sh is an example bash debugging script from Anthropic's December 11, 2025 article on configuring Claude Code hooks, the shell commands that run automatically on session events. It wraps a hook's real command. The script captures stdin into a variable, logs the timestamp, event name and tool name to `~/.claude/hooks.log`, and then pipes the input to the actual tool.

```bash
#!/bin/bash
LOG=~/.claude/hooks.log
INPUT=$(cat)

TOOL=$(echo "$INPUT" |
 jq -r '.tool_name // "n/a"')
EVENT=$(echo "$INPUT" | jq -r '.hook_event_name // "n/a"')

echo "=== $(date) | $EVENT | $TOOL ===" >> "$LOG"

echo "$INPUT" | "$1"
CODE=$?

echo "Exit: $CODE" >> "$LOG"
exit $CODE
```